Five clients account for most of the repeat work at a commercial cleaning company, and its owner would like more clients of the same kind. She can name the five easily, but describing what they have in common is harder.

She does have what `lookalike-prospect` works from. This component of the Lusha plugin for Claude finds companies or contacts similar to a set of references, meaning examples that the user supplies as the model to match. It then enriches the results, adding verified phone numbers to what it found. Lusha's listing in the Claude marketplace gives "find companies like my best customers" as the kind of request it is meant for. The owner could use that phrase in a Claude chat with Lusha connected and offer her five clients as the references.